"One slot per artifact" is a rule of the full report viewer in the claude-api skill's eval hill-climbing workflow for Claude apps. Normally, fenced `html`, `svg` and `json` blocks in an assistant turn's text get an inline-render toggle. When a trace turn has `attachments`, the viewer suppresses that toggle for the fenced blocks in that turn. The output therefore goes in `attachments` once, and the response text stays plain source:

```json
{"role":"assistant","content":"...","attachments":[{"kind":"html","ref":"v2/out/case_3.html"}]}
```